**Choosing an OAuth flow by situation in a Zoom App**

When a user first installs a Zoom App from the Marketplace, authorization runs through a browser that redirects back, which is the web-based redirect flow. Later authorizations can stay inside Zoom as a popup without any redirect, an approach named In-Client OAuth and rated as the best user experience. An app that needs authentication outside Zoom turns to an external provider, Auth0 or Google for example, through third-party OAuth. This mapping comes from the Zoom Apps SDK OAuth reference in the Zoom plugin, a partner-built Claude plugin in the anthropics/knowledge-work-plugins repository on GitHub.